A catering company's event planner uses Claude with a supplier-price tool that runs on the company's own server. One long plan pauses after Claude has written a complete call to that tool. The developer considers running it, attaching the prices and rewording the request before continuing.

Resumable Messages, the Claude API beta behind the `resumption-2026-10-08` header, expects something narrower while `stop_details.resumption.type` is `"available"`. The resuming request is the original request sent again, and only the fields that are allowed to change may differ. The complete blocks go into the turn's `assistant` message, and a complete `tool_use` block among them goes back with no `tool_result` attached. `resumption.token` takes the paused response's token. If any response returned a `container`, the planner sends the container ID too. The rewording is therefore left out unless it touches only a field that can change.